**Timeline: Claude.ai's OAuth discovery for MCP servers without PRM**

This timeline follows a draft announcement in Anthropic's anthropics/claude-ai-mcp repository. It concerns Model Context Protocol (MCP) servers that require OAuth but do not implement Protected Resource Metadata (PRM), the means by which a server names its authorization server.

**Before January 8, 2026.** When Claude.ai connected to such a server and PRM discovery failed, it tried a path-aware fallback. It took the MCP server's path and appended it to `/.well-known/oauth-authorization-server`, producing an address such as `/.well-known/oauth-authorization-server/v1/mcp`.

**The 2025-11-25 MCP specification.** According to the draft, the fallback was removed as part of Claude.ai's adoption of this version of the specification.

**From January 8, 2026.** Authorization server metadata discovery for a server without PRM is root-based only. With the example server `https://mcp.example.com/v1/mcp`, Claude.ai requests `https://mcp.example.com/.well-known/oauth-authorization-server`. The longer address, `https://mcp.example.com/.well-known/oauth-authorization-server/v1/mcp`, is no longer attempted.

**Constant across both periods.** Two mechanisms came through the deprecation unchanged. One is root-based discovery at `/.well-known/oauth-authorization-server`. The other is the set of default endpoint conventions, `/authorize`, `/token` and `/register`. What the draft describes as removed is the step that appended the MCP server's own path when PRM was unavailable.